One of Elena's Claude Code sessions is midway through a long series of edits and test runs. Another finished its task an hour ago and is sitting quiet. She wants both to hear about a renamed config key, and she wonders whether she has to wait for the busy one to stop or nudge the quiet one awake.

Neither is needed with cross-session messaging, the Claude Code feature in which one session's Claude sends text to another. Timing depends on the receiver's state. During an active turn, the receiving Claude reads the message between tool calls, so the busy session picks it up while still working. When the receiving session is idle, Claude Code starts a new turn with the message. Both cases assume that the receiving session's inbound controls let the message be delivered.